**Q: My understanding is that if I quit Claude Code while a remote MCP server is running a task, the job survives and I can get back to it later. Have I got that right?**

Yes. An MCP task, meaning a tool call that the server runs as a background job, keeps running on a remote server after you exit Claude Code. To pick it up again, resume the same session you were in. Two conditions matter here: the behavior is described for tasks on a remote server, and it is that same session which reconnects you to the task. MCP tasks were announced on Nov 6, 2026, in public beta for the Claude Code terminal.